The choice of what to do after a vendor contract review stays with the lawyer, so the review ends with a set of options to choose from. Five defaults seed the list (draft the X, escalate, get more facts, watch and wait, something else), and Claude is instructed to adapt them to the results at hand rather than treat them as fixed. This closing element is the next-steps decision tree, specified in `## Outputs` of the commercial-legal plugin's CLAUDE.md and required by the vendor-agreement-review skill in Anthropic's claude-for-legal repository.